Just two versions of a Claude-powered app, the starting baseline and the winning variant, get one further eval run after a hill-climbing loop finishes, provided the cases were divided three ways. That division is optional. Where it was used, the closing run is made on the portion of cases that was kept aside for the end, called the held-back test slice.